**"Input should have timezone info" when listing local sessions**

My timestamp looks fine to me: `2024-03-01T00:00:00`. The Claude Compliance API local session list still rejects it. What's missing?

**Answer:** The UTC offset is missing. The local session list (`GET /v1/compliance/apps/sessions/local`, covering sessions that run on users' machines) refuses a timestamp that has no offset. It returns a 400 `invalid_request_error` with the message `created_at.gte: Input should have timezone info`. Send values for the Compliance API's `created_at.*` and `updated_at.*` filters in RFC 3339 format with the offset written out. Either of these forms works:

```text
2024-03-01T00:00:00Z
2024-03-01T00:00:00+00:00
```

Use an explicit offset for all your timestamp filters, whichever endpoint you call.